Join explosion, as described by the `/validate-data` skill in the data plugin of Anthropic's knowledge-work-plugins repository, is a many-to-many join that silently multiplies rows and so inflates counts and sums. The skill detects it by counting rows before and after the join:

```sql
-- Check row count before and after join
SELECT COUNT(*) FROM table_a;  -- 1,000
SELECT COUNT(*) FROM table_a a JOIN table_b b ON a.id = b.a_id;  -- 3,500 (uh oh)
```

If the count increases, the join relationship should be investigated to see whether it is really 1:1 or 1:many.